**Q: Building the image for my Claude Managed Agents self-hosted sandbox. Does `/workspace` have to be there up front, or can it appear later?**

It has to be there first. `EnvironmentWorker`, the SDK worker class that serves custom tools in a self-hosted sandbox (beta), takes its working directory as `workdir`, and that directory must exist by the time the worker starts. In Python the argument looks like this:

```python
workdir="/workspace",
```

So the order is to create the directory and then launch the worker. `/workspace` is the path that the custom tool samples use, and macOS has separate guidance on which working directory to pick. The class is available in the Python, TypeScript and Go SDKs.